A travel-deals newsletter runs an agent every few hours to gather fare changes. After the developer enabled async tools for these runs, each attempt began failing with a rejection, while the schedule kept firing as usual.

The job is a scheduled deployment in Claude Managed Agents (beta), and async tools are controlled by its `async_tools` setting. When a deployment runs sessions with async tools and a run's session can't use them, that run fails with `session_creation_rejected_error`. The deployment does not pause, so the failures can repeat at each trigger.

If runs keep failing this way, the developer updates the deployment to turn async tools off by setting `async_tools` to this value:

```json
{"type": "disabled"}
```

Sending `null` gets a 400 error. Each session copies the setting when it starts, so the change applies from the next run.